**Why would the built-in file policy be useless for a remote browser? A path is a path.**

A path only means something on a particular filesystem. The path check that ships with the Claude SDK browser toolset (beta) is `BetaLocalFilePolicy` in Python and `BetaNodeFilePolicy` in TypeScript. It examines the filesystem of the process that runs the SDK. A remote browser, such as one in another container, at a DevTools URL, or on a hosted service, reads and writes a filesystem of its own. The policy inspects one filesystem while the browser uses another, so it offers no protection there.

The SDK also can't detect that a browser is remote, so recognizing this situation is your job.